**Toolset call order: a fixed limitation**

The browser toolset and the computer toolset, both in beta in Claude's Python and TypeScript SDKs, each execute their own calls one at a time. If a turn holds a `left_click`, a `type` and a `screenshot` for the same computer toolset, those three never overlap. The SDKs have no option for parallel calls within a toolset, and the behavior can't be turned off.